Users of a screenplay-feedback app can flip a selector mid-chat from Sonnet 5.5 to Claude Fable 5.2. The developer has verified that the system prompt, tools and messages are replayed exactly as sent, and concludes that Claude's earlier reasoning must carry across the flip.

That conclusion covers only one of two checks in the Claude API. Preserved thinking, which both models have, matches each `thinking` block's `signature` against the conversation that produced it, and the app's append-only history handles that part. A separate model check decides whether the current model can read a given block at all. The signature records which model produced the block, and this second check matters whenever a conversation switches models partway through. The developer should treat the selector as its own case and test conversations that switch models, since unchanged history does not settle whether Claude Fable 5.2 can read the earlier blocks.